# Lab exercise: wrap an Anthropic Go SDK call in your own span

**Goal.** Make a Go program print OpenTelemetry spans to the console, with its call to the Claude API nested beneath a span that the program starts itself. A span is a timed record of one operation, and spans nest to form a trace.

**Part 1: imports.** Add `go.opentelemetry.io/otel`, `go.opentelemetry.io/otel/exporters/stdout/stdouttrace`, `go.opentelemetry.io/otel/propagation`, and `sdktrace "go.opentelemetry.io/otel/sdk/trace"`.

**Part 2: console output.** Create a pretty-printing stdout exporter, attach it to a tracer provider, register the provider and the propagator, and then create the client.

**Part 3: nesting.** Start a span of your own and make the SDK call inside it.

**Solution**, given an existing `ctx` and message `params`:

```go
exporter, err := stdouttrace.New(stdouttrace.WithPrettyPrint())
if err != nil {
    panic(err)
}
provider := sdktrace.NewTracerProvider(sdktrace.WithSyncer(exporter))
defer provider.Shutdown(ctx)
otel.SetTracerProvider(provider)
otel.SetTextMapPropagator(propagation.TraceContext{})

client := anthropic.NewClient()

ctx, span := otel.Tracer("my-service").Start(ctx, "summarize_issues")
defer span.End()

message, err := client.Messages.New(ctx, params)
```

**Discussion.** `Start` returns a new context along with the span, and that returned `ctx` is the value the SDK call must receive. `defer span.End()` closes the span when the function finishes. The intended structure has `summarize_issues` outermost, the SDK span inside it, and the Claude API span inside the SDK span. That last link depends on the `traceparent` header, which the Go SDK sends only because the propagator was registered in Part 2.